**Q: Is `ctx.tabURL` in my approval callback the page the action will definitely run on? And if it's `undefined`, can I treat the tab as blank?**

No on both counts. In a `confirm` callback for the beta browser toolset (`browser_toolset_20260801`) in the Anthropic TypeScript SDK, `ctx.tabURL` is the target tab's URL as of the driver's last report. The page could have navigated since then, and an approved call executes wherever the tab happens to be by that time.

An `undefined` value means the page is unknown, not that the tab is empty. You will see it on the first call, and for a tab that the driver's report does not list.